An IT administrator notices that a colleague's automatically increased spending cap shows an end date of yesterday, yet the higher amount is still in force. He wonders whether the report is broken.

It is working as described. In the `anthropic_beta_effective_spend_limits` data source of the Anthropic Terraform provider (public beta), `items.auto_raise.expires_at` is the RFC 3339 datetime at which an automatic raise expires, which is the start of the limit's next period.

Expiry and reversal are separate events. The limit keeps the raised amount until Anthropic reverts it some time later, so `expires_at` can be in the past. A past date therefore does not show that the limit has already dropped. To see the effective limit, the administrator reads the row's `amount`.